Should old material in a long Claude API conversation be condensed or simply dropped? If a summary is wanted, the feature is compaction, requested with type `compact_20260112` and beta `compact-2026-01-12`. If stale tool results or thinking blocks should disappear with no replacement text, the feature is context editing (also beta). The two are separate, so neither of context editing's clearing strategies produces a summary.